**Follow-up questions on a huge manual**

Tomás maintains a help tool for aircraft mechanics. It loads an entire maintenance manual into the system prompt, and mechanics ask many follow-up questions. Every follow-up pauses noticeably before text appears.

This is the workload where prompt caching on the Claude API saves time. Caching stores the prefix, the repeated opening part of the prompt, so later calls don't reprocess it. The saving in time to first token grows with the prefix's size and with the number of calls that reuse it, so it adds up on longer tasks with more turns.

A Claude Cookbook test (November 2, 2026) ran a two-turn conversation on Haiku 5.5 at low effort with a system prompt of about 146,000 tokens. The wait until the second answer began fell from 1.7s without caching to 0.5s with it (median of five runs). Latency varies with service conditions, so results may not replicate.